`ILiveTranscriptionMessageInfo` is the object that carries a live transcription message in the Zoom Meeting SDK for Windows. The Zoom plugin's captions example calls three of its methods. `GetMessageOperationType()` gives an `SDKLiveTranscriptionOperationType`, `GetMessageContent()` gives the text as `const zchar_t*`, and `GetSpeakerID()` is read into an `unsigned int` speaker ID. Listener methods receive it as a pointer named `messageInfo`.

```cpp
SDKLiveTranscriptionOperationType opType = messageInfo->GetMessageOperationType();
const zchar_t* content = messageInfo->GetMessageContent();
unsigned int speakerId = messageInfo->GetSpeakerID();
```